**What must come right after a tool call request**

Once the model asks for tools in a Model Context Protocol (MCP) sampling conversation, the very next message MUST answer all of those requests. That message has the user role, contains nothing except tool results, and leaves no request unmatched. A call with `id: "call_abc123"` needs a result with `toolUseId: "call_abc123"`. In MCP's terms, the requests are `ToolUseContent` blocks and the answers are `ToolResultContent` blocks. Because protocol version 2026-07-28 deprecated sampling (server-requested LLM generation via the client), new systems SHOULD NOT build on it and current ones SHOULD move to provider APIs.